**Every kind of case seen, without every case read**

Once the test set for a Claude app grows far beyond a hundred inputs, a request to read it end to end will not be honored in full. Human attention is better spent on a smaller selection that spans the groups in the set, for example some short queries, some long ones and some known failures. Cases outside that selection are left to programmatic checks. The portion the owner reads before approving the inputs is called a stratified sample.